Daniel, a product manager at an online bookshop, is preparing a brief for the developer who will link the shop's inventory to Claude. He would like to know which details to gather beforehand so that the planning session goes quickly.

The developer will use `build-mcp-server`, the front door of Anthropic's `mcp-server-dev` plugin for building MCP servers. Before recommending anything, the skill asks four things:

1. What the developer is connecting to.
2. Who will use the server.
3. How big the action surface is.
4. Whether in-chat UI is needed.

These answers matter because the skill derives its recommendation from them, choosing among remote streamable-HTTP, an MCP app, MCPB and a local stdio prototype. Daniel's brief can therefore name the inventory system, the intended users, the set of actions, and any need for forms or pickers in chat.